A mobile developer opens an old service file before moving it to Claude Opus 4.7. It has hard-coded model names, manually set thinking options, and some beta headers that nobody remembers adding. She wants to know which of these her IDE can help with.

JetBrains gave a list. It said that when migrating to Claude Opus 4.7, the Claude API skill can do four things:

- update model references
- move manual thinking settings to adaptive thinking
- clean up outdated parameters and beta headers
- suggest the right effort level inline

The skill, also written claude-api, gives Claude knowledge about Claude API code and is available on JetBrains IDEs and Junie. JetBrains presented this migration as a good example of an upgrade becoming a guided IDE workflow.